A one-time prompt to allow a Bedrock or Vertex endpoint began appearing for some third-party (3P) Claude Desktop users on 2026-08-13. It was shown to people who had supplied the bootstrap server URL on their own, through Settings or a local config file, and the server-delivered endpoint waited for their approval. Deployments with a bootstrap URL from device management, or with `trustBootstrapDelivery: true`, were unaffected. Version 1.30096.1 extended this prompt, already used for `inferenceGatewayBaseUrl`, to `inferenceBedrockBaseUrl` and `inferenceVertexBaseUrl`.